**Q: QA wants to watch our schema-failure path run against the real Claude API, not a mock. Doable?**

Yes. Send this as a raw JSON schema for structured outputs, with a short prompt:

```json
{
  "type": "object",
  "properties": {
    "next": { "$ref": "#" }
  },
  "required": ["next"],
  "additionalProperties": false
}
```

Every object must contain another object, so no JSON can match it. Use a model that returns the stop reason `schema_enforcement_failed`, which is available on models later than Claude 5.5, and set `max_tokens` to at least 1,024. The request is billed normally.

Keep this schema inside the test. Recursive schemas aren't supported in structured outputs, even though the API accepts this particular one.